Nearer two hours is the expected length of a miniprotein binder design run on a cluster, compared with about an hour of session time on one local GPU, and the reason is that each step waits to schedule. The prompt itself stays the same as on the single GPU machine, since the location of the GPU work is already recorded in `TOOLS.md`. The only addition is the line "follow the rules in binder-gauntlet/cluster/README.md". These instructions form step 3 of Route B in the Binder Gauntlet guide, in Anthropic's anthropics/life-sciences repository.